Before a message from an always-on agent reaches its user, a sequence of steps has taken place. A dispatcher service delivered it from the outbox, where the agent added a row after finishing its run. During that run, the agent read its memory, acted within its permissions, and saved what it learned. The run began when a worker service took an event (a timer, webhook, or user message) from the event inbox and woke the agent in an existing or new session. Anthropic's "Building always-on agents" describes this flow as how the five primitives fit together in a custom build.